Someone who wants to manage a WordPress site with Claude can find a plugin for that purpose in the Claude marketplace. Content, site administration and WooCommerce are the areas it names, and its description adds "and more" after those three. The work passes through the WordPress MCP Adapter. This plugin appears in the marketplace under the name Wordpress MCP, with an "Add to Claude" link on its page.